**A scripted transcript that stops on the wrong turn**

Imagine a Python script that writes both sides of a sample dialogue and sends it to the Claude Messages API. If the list finishes on a turn that the developer wrote for the assistant, as below, `claude-opus-5-6` returns a 400 error, whichever API version the request uses.

```python
messages = [
    {"role": "user", "content": "Name a primary color."},
    {"role": "assistant", "content": "One primary color is"},
]
```

That closing message is a prefill, which no model apart from Claude 4.5 and earlier ones accepts. Assistant turns that sit anywhere else in `messages` aren't prefills, so ending on a `user` message avoids the rule.